`tool_choice` and the advisor tool each had a breaking change on Claude Sonnet 5.5 at its September 28, 2026 launch. Setting `tool_choice` to type `any` or type `tool`, the two forms of forced tool use, produced a 400 error. The advisor tool, for its part, rejected three models in the advisor role: Claude Opus 4.8, Claude Opus 4.7, and Claude Sonnet 5. Code written for Claude Sonnet 5 could run into either change.